The FAQ template in the `/kb-article` skill (customer-support plugin, Anthropic's knowledge-work-plugins repository) gives a quick answer to a common question. Its title is the question in the customer's words, followed by a direct answer of 1-3 sentences:

```
# [Question — in the customer's words]

[Direct answer — 1-3 sentences]

## Details
[Additional context, nuance, or explanation if needed]

## Related Questions
- [Link to related FAQ]
- [Link to related FAQ]
```

The skill says to answer in the first sentence, to group related FAQs and link between them, and to keep the piece concise. An answer that needs a walkthrough is a how-to, not an FAQ.